Several teams share one agent that is fixed to US model processing. Ibrahim needs a single trial run with global processing, and his plan was to edit the agent, run the trial and switch it back.

Claude Managed Agents (beta) has a safer route: pass an `agent_with_overrides` object to `sessions.create`. It replaces the model config, including the `inference_geo` geography pin, for that session only, and the agent resource is untouched. In the Python SDK (`anthropic>=0.121.0`):

```python
import anthropic

client = anthropic.Anthropic()
override = client.beta.sessions.create(
    agent={
        "type": "agent_with_overrides",
        "id": agent_id,
        "model": {"id": "claude-sonnet-5-5", "inference_geo": "global"},
    },
    environment_id=env_id,
    betas=["managed-agents-2026-04-01"],
)
print(override.agent.model.inference_geo)
```

Two rules still apply. The geography must be allowed by the workspace's `allowed_inference_geos`, and members of a multiagent roster must still all agree.